Teams that want production workloads to be fast and predictable need to keep costs under control and reliability high. Anthropic names two means to those ends for teams running its Claude models on Google's cloud: prompt caching and dedicated capacity. Both are part of Claude on Google Cloud, where Anthropic presents them as the way to optimize performance and efficiency.